**Why a prompt edit shows up in manual sessions but not scheduled runs**

After an agent's prompt is edited in Claude Managed Agents, manually started sessions pick up the change while scheduled runs carry on without it. The edit produced a new agent version, and the deployment behind the schedule is still tied to the version fixed when it was created. The remedy is to pass the bare agent ID, which stands for "latest version", in a call to `deployments.update`.